**Claude Code on FreeBSD**

*I'm fairly sure the Claude Code installer used to download something on my FreeBSD box. Now it says the platform is unsupported. Did FreeBSD support get dropped?*

What you remember wasn't working support. Before v2.1.205, the Claude Code installer treated FreeBSD as Linux and downloaded a binary that couldn't run there. Now the installer reports FreeBSD as an unsupported platform instead.

Prebuilt binaries exist for `darwin-arm64`, `darwin-x64`, `linux-x64`, `linux-arm64`, `linux-x64-musl`, `linux-arm64-musl`, `win32-x64` and `win32-arm64`. FreeBSD isn't among them, and Claude Code ships no binary for platforms beyond those eight.